Container reuse and batching are the two performance practices for programmatic tool calling on the Claude API, the feature in which Claude writes code that calls a developer's tools inside a code execution container. Reusing a container means sending several related requests to the same container, so that its state is maintained between them. Batching means grouping similar operations into a single code execution whenever that is possible.